**How to read every page of the Claude Enterprise usage report**

These steps apply to the legacy endpoint `GET /v1/organizations/analytics/usage_report`, which serves Claude Enterprise organizations and needs an API key with the `read:analytics` scope. A new integration should call `GET /v1/organizations/analytics/usage` instead.

1. Request the first page. The `anthropic-version` header is optional.

```bash
curl -G https://api.anthropic.com/v1/organizations/analytics/usage_report \
    -H 'anthropic-version: 2026-10-21' \
    -H "Authorization: Bearer $ANTHROPIC_API_KEY" \
    -d 'starting_at=2026-09-01T00:00:00Z'
```

2. Read the five top-level fields. `data` holds the time buckets, `organization_id` identifies the Organization, `data_refreshed_at` tells you how fresh the numbers are, and `has_more` and `next_page` drive pagination.

3. Note `data_refreshed_at`, the RFC 3339 timestamp of the newest data refresh that the request reads. It is set when the first page is served, and later pages repeat it unless the first page returned null. Null means that no export yet covers any part of the range, and every bucket's `results` list is then empty.

4. While `has_more` is true, send the opaque `next_page` cursor as `page` and change nothing else. When `has_more` is false, `next_page` is null and you are done.

```bash
curl -G https://api.anthropic.com/v1/organizations/analytics/usage_report \
    -H 'anthropic-version: 2026-10-21' \
    -H "Authorization: Bearer $ANTHROPIC_API_KEY" \
    -d 'starting_at=2026-09-01T00:00:00Z' \
    --data-urlencode "page=$NEXT_PAGE"
```

5. Handle HTTP 410. A cursor can expire after the underlying data refreshes, and the remedy is to restart from the first page.

6. Treat buckets later than `data_refreshed_at` as incomplete. The data typically refreshes every 4 hours. For stable results, set `ending_at` to the `data_refreshed_at` value or an earlier time.